Before querying Euromonitor International's market intelligence from Claude, a user needs a subscription that is active and that includes the industries and geographies they plan to ask about. Where an organization's policies call for it, the administrator of the Claude workspace must also approve enabling the connector. These are the listed requirements for the Euromonitor Passport connector in the Claude marketplace.